An engineer building a purchasing assistant has two flows that look alike in her code. In one, a buyer clicks Allow or Deny before the agent runs a tool. In the other, her server looks up a supplier price itself and reports the answer. She has been handling both replies with one function and mislabeling them.

Managed Agents on Amazon Bedrock treats these as separate events, both sent through the beta Send Events endpoint (`POST /anthropic/v1/sessions/{session_id}/events`). In the response's `data` array, the buyer's click appears as a `BetaManagedAgentsBedrockUserToolConfirmationEvent`, which approves or denies a pending tool execution. The price lookup appears as a `BetaManagedAgentsBedrockUserCustomToolResultEvent`, the event a client sends to supply the result of a custom tool execution.

To send that result, she uses type `user.custom_tool_result` and sets `custom_tool_use_id` to the id of the matching `agent.custom_tool_use` event.